A release engineer named Aiko wants Claude Code to use a tool that her company's administrators have blocked. She tries launching with `--allowedTools` naming that tool, and it stays blocked.

Claude Code is behaving as designed. If a tool is denied at any level, no other level can allow it. Her company's block lives in managed settings, the administrator-deployed tier, and a managed settings deny can't be overridden by `--allowedTools`. The deny has to be changed where it was set.

The command line does work in the tightening direction. With `--disallowedTools`, Aiko can add restrictions beyond what managed settings define, which suits a session where she wants Claude Code to do less than company policy permits.

This precedence covers settings files and command line arguments. Whether a deny rule holds over a mod she installs is a separate question.